A data scientist belongs to both a large Engineering group and a small Forecasting group, each with its own shared Claude money. The admin notices that her work is charged to Engineering and wants Forecasting to pay.

Both groups have pooled group budgets, a beta feature of Claude Enterprise plans that gives a group one shared monthly amount. When a user belongs to more than one group with a pooled budget, the largest pays first by default, then the next largest with usage remaining.

To change the order, the admin goes to Organization settings > Usage and selects "Custom order" in the Pooled budget priority card. He uses the arrows to arrange the groups with the most specific team first, placing Forecasting above Engineering, and clicks "Save order." From then on, the first pooled budget in the list with budget remaining pays.